**If I delete `secrets.env` after setting up self-hosted Claude Managed Agents on Kubernetes, haven't I just thrown away my Postgres password?**

You haven't. The password is generated into `secrets.env` as `PG_PASSWORD` with `openssl rand -hex 32`, and before you delete that file you copy it into the Secret `cma-server-db` as `PGPASSWORD`. That Secret, in the namespace `cma-server`, keeps it.

The password belongs to a PostgreSQL login role named `cma_server`, which owns a database of the same name. An administrator creates both, for example from `psql`, with the value of `PG_PASSWORD` in place of `...`:

```sql
CREATE ROLE cma_server LOGIN PASSWORD '...';
GRANT cma_server TO CURRENT_USER;
CREATE DATABASE cma_server OWNER cma_server;
```